**Q: Is there an API call that tells me which GitHub repos one of our Claude Tag Bundles lets Claude touch?**

Yes. The Claude API has a beta endpoint for this, named Get Bundle Repositories:

```
GET /v1/organizations/claude_tag/bundles/{bundle_id}/repositories
```

The response covers the GitHub repositories to which that Claude Tag Bundle grants Claude either write access or read-only access, and each one is listed under its current name. Two kinds of access are missing from the result. Access to repositories that belong to a personal account is not returned, and neither is any access that Claude's GitHub App cannot use at the moment. A repository missing from the response may fall into one of those two groups.